**Will Zoom co-browsing run in a given browser?**

Version 80 is the minimum for both Chrome and Edge, Firefox must be 78 or later, and Safari must be 14 or later. Internet Explorer is excluded altogether. Even a supported browser can run into limits, because privacy modes restrict behavior and third-party cookies are required for reconnecting after a refresh. These are the Zoom Cobrowse SDK's browser requirements as stated in the `zoom-cobrowse-sdk` skill, which belongs to the partner-built Zoom plugin in anthropics/knowledge-work-plugins on GitHub.